**How do I turn a label GUID into the name our staff see in Purview?**

List your labels in Microsoft Purview and map each `label_id` to its display name from that list. `label_id` is the GUID that Claude's Compliance API includes on every entry of `purview_sensitivity_labels.labels`, the field that reports an uploaded file's sensitivity labels (in beta for Claude Enterprise organizations).

You may be tempted to use `label_name` as a shortcut. That field holds the name stored in the file, which can differ from the label's display name in Microsoft Purview, and it isn't always present. A lookup table built from Purview's own label list and joined on `label_id` gives you the display names.